Prompt injection can reach Claude through tab metadata as well as page content. In the Claude API's browser use tool, a page supplies its tab's title and URL, and both become part of the text Claude reads. Passing the API's length and character checks does not make those values safe, since the checks are only a baseline. Because the API renders a tab URL exactly as given, your application should sanitize it before placing it in the `tabs` list of the `browser_state` content block.